**Using a platform's catalog or checkout server without bypassing the gates**

Every write made by Anthropic's Claude Commerce Agents stays behind the provenance gates, even when a business relies on an MCP server supplied by its commerce platform for catalog, cart or checkout. A backend method makes the call to that server on the server side. For a hosted deployment, the platform's server is mounted next to the shopping or merchant role's own server by the Managed Agents manifest.